Connected tools sometimes return nothing on a support question. In that case the prescribed response has two parts: research the topic on the web, and ask the user for internal context. Claude can request internal docs or knowledge base articles, ask about chat channels worth checking, or ask "Is there a subject matter expert who would know the answer?" This fallback is written into the customer-research skill of Anthropic's customer-support plugin.